Every Monday, Fatima prepares a short report for the owner of a bicycle shop on what Reddit riders are discussing. She has two concerns about pulling that material into Claude Desktop: waiting on slow lookups, and passing along numbers that did not really come from Reddit.

The marketplace listing for the Reddit MCP Buddy plugin makes a claim about each. Under the heading "Smart Caching," it promises "Fast responses with intelligent caching." Caching means keeping retrieved data so that it can be reused. Under "Clean Data," it says the plugin returns "Only real Reddit data, no fake metrics."

Both statements are the listing's own description of Reddit MCP Buddy. For Fatima, the caching claim speaks to speed, and the clean data claim speaks to whether the figures in her report come from Reddit itself.